**Finding out which level a Slack workspace setting comes from**

To trace a Claude Tag setting of a Slack workspace back to the settings level that supplies it, no special query parameter is required. The beta Claude API endpoint Get Slack Workspace, at `GET /v1/organizations/claude_tag/slack_workspaces/{id}`, reports the originating level whether the request sets `include_inherited` or leaves it out. That information sits in the response object named `sources`.